**Explaining how an organization uses its data**

Table and column definitions say nothing about which analyses an organization commonly runs, which important metrics it derives from the data, or how the data is used there. Writing those points into the prompt, next to the schema, gives Claude more to work with when it translates a plain-language question into SQL, and can improve the queries. "Text to SQL with Claude," a Claude Cookbook guide published September 23, 2024, recommends this addition and labels it business context.